**What do I need to get the monthly recap on my iPad? And where did it go on desktop?**

On iOS and Android, update the Claude app to its newest version. iPhone and iPad also need iOS 26 or later for now. In the mobile app, open Settings and tap "Reflect." On the web and Claude Desktop with the updated Settings layout, the monthly recap (Claude's summary of your usage) is under **Settings > Wellbeing**, where you select "View" under **Reflect**. You also need a Free, Pro, Max or Ultra plan with memory on, and the recap isn't on every account yet.